One line of `Verified` output followed by no more, while checking an MCP tunnel release for Claude Enterprise, means that the chart passed, `tunnel-gateway` failed, and `tunnel-client` was never checked. That release must not be deployed, since all three lines are required.

```bash
(
  set -- \
    --certificate-identity-regexp '^https://github\.com/anthropics/(mcp-gateway|tunnel)/\.github/workflows/publish\.yml@refs/heads/main$' \
    --certificate-oidc-issuer https://token.actions.githubusercontent.com
  for REF in \
    us-docker.pkg.dev/anthropic-public-registry/charts/tunnel@<chart-digest> \
    us-docker.pkg.dev/anthropic-public-registry/images/tunnel-gateway@<gateway-digest> \
    us-docker.pkg.dev/anthropic-public-registry/images/tunnel-client@<client-digest>
  do
    cosign verify "$@" "$REF" > /dev/null &&
      cosign verify-attestation --type slsaprovenance1 "$@" "$REF" > /dev/null &&
      echo "Verified $REF" || exit 1
  done
)
```

This script runs on cosign 3 or later and takes its digests from the MCP tunnel releases page. The early stop comes from `|| exit 1`, which fires when either `cosign verify` or `cosign verify-attestation --type slsaprovenance1` fails.